**Does every Claude feature work the same no matter which cloud I call it through?**

No. Availability is decided feature by feature on each of five provider platforms: the first-party Claude API, Claude Platform on AWS, Amazon Bedrock, Google Cloud Vertex AI and Microsoft Foundry. On any one of them a feature can be generally available (GA), in beta, not supported, or unconfirmed, which means nobody has verified it either way.

Web fetch shows the spread: it is GA on the Claude API and Claude Platform on AWS, unsupported on Bedrock and Vertex AI, and available on Foundry, where the Hosted on Azure option offers only the basic `web_fetch_20250910`. Compaction, by contrast, is generally marked beta on all five.